**Q: Claude Sonnet 5.6 input costs double what Claude Haiku 4.5 input does, so cached reads cost double too, right?**

They come out equal. A prompt cache read is billed as a share of the model's base input price, and that share depends on the model:

- **5%:** Claude Opus 5.5, Opus 5.6, Sonnet 5.5 and Sonnet 5.6
- **2.5%:** Claude Fable 5.1, Fable 5.2, Mythos 5.1 and Mythos 5.2
- **10%:** other models, Claude Haiku 4.5 included

Claude Sonnet 5.6 reads cost 5% of $2, or $0.10 per million tokens. Claude Haiku 4.5 reads cost 10% of $1, also $0.10 per million tokens. Look up both the input price and the percentage for each model you compare.